**Worked example: dictating an email with quick write**

On December 17, 2026, the Claude changelog announced that quick write, a voice feature of Claude Desktop, was rolling out in beta. The feature lets a user dictate with Claude into other apps on the computer, and it types the result where the cursor is. This example follows one user who has already enabled it.

*The task.* Maya has a long email to write and would rather speak it than type it. She opens a draft in her email app and clicks in the message body, so the cursor sits where the text should begin.

*Dictating in place.* She holds the dictation key and starts talking. Since quick write puts its text at the cursor, the email is written directly in the draft she has open.

*Correcting herself.* Partway through, Maya names the wrong day for a meeting and then says the right one. She has left the settings at their defaults, and by default quick write cleans up what a person says. That cleanup is what allows her to correct herself as she talks.

*Wanting exact words.* For a later message, Maya decides she wants the text to match precisely what she says aloud. She turns off the setting called Clean up dictation, and quick write then gives her exact words in place of a cleaned-up version.

*The two modes.* With Clean up dictation on, which is the default, speech is tidied. With it off, the wording is kept as spoken. In both cases the text is typed at the cursor.